A maintainer reads the entire diff before any entry becomes public, comparing the export with a checkout of the public repository. The export begins from a clean, current checkout of `main` in a private repository, where entries are staged and which counts as the source of truth. The maintainer also does the commit and push themselves. This manual process is how Anthropic's DevRel team publishes anthropics/claude-code-playground on GitHub.